Dmitri administers an MCP server over HTTP whose permissions are created on the fly as new projects appear. He has written a nightly job that copies every one of them into the server's published permission list, and the job keeps falling behind.

MCP authorization (specification version 2026-07-28) does not ask for that job. The published list is the `scopes_supported` field of the Protected Resource Metadata document, and servers are not required to surface every dynamically issued scope there. What the specification does ask is that servers SHOULD strive for consistency in how they construct scope sets. A scope missing from the list can still reach clients through the `scope` parameter of the `WWW-Authenticate` challenge. Clients MUST treat that challenge as authoritative for the current operation and MUST NOT assume how it relates to `scopes_supported`.